To set a Claude Tag Bundle's instructions from the Anthropic TypeScript SDK, the operation to use is Update Bundle, which shipped on 2026-11-16 in version 1.9.0. Reading them back became possible at the same time, because `instructions` started being returned on Bundle. The release also brought source and error codes to the endpoints that read role-based access control (RBAC) Roles.